A request for several drafts is handled by subagents on Opus working in parallel in one writing agent built with Claude Managed Agents. Ahead of the drafting sits a lead agent on Haiku, which receives each request, asks brief follow-up questions if they are needed, and hands off the writing. Built with multiagent orchestration (delegation from a lead agent to specialists) and outcomes (grading against a rubric), this agent sits behind the API and CLI of Spiral by Every.